`oss-review`, the open source license compliance skill in Anthropic's `ip-legal` plugin (claude-for-legal repository), sorts each package into one of six categories: permissive, weak copyleft, strong copyleft, public domain, non-OSI, or unknown. Non-OSI covers source-available licenses that the skill says are not open source. When a package's license is unknown, the skill has Claude flag it as "needs review" instead of treating it as permissive by default.